# A Claude Desktop gateway connection with no credential

Inference that does not start on a Claude Desktop gateway connection after October 7, 2026, 12:00 PM Pacific Time can come from a sign-in value that the app now reports as invalid. The connection is left without a credential when no other credential field describes how to sign in. Setting `inferenceCredentialKind: "interactive"` is the stated replacement. The value it replaces, deprecated in v1.40609.0 (2026-08-27), is `"sso"` on the key `inferenceGatewayAuthScheme`.